**Reading Zoom Phone call records: single-record and list scopes**

The Zoom plugin, a partner-built plugin in the anthropics/knowledge-work-plugins repository, includes a granular OAuth scopes reference at `skills/oauth/references/granular-scopes.md`. The file pairs Zoom API endpoints with their granular scopes and cites Zoom's developer documentation page on granular OAuth scopes as its origin. Call Logs, Call Queues and Carrier Reseller are among its Zoom Phone tables.

The Call Logs table has two scope families for reading call records. The first is `phone:read:call_log`, which appears only with a suffix, as `phone:read:call_log:admin` or `phone:read:call_log:master`. Four endpoints use it: Get call log details, Get call history, Get call history detail and Get call element. None of the four lists a bare `phone:read:call_log`.

The second family is `phone:read:list_call_logs`, and its available forms depend on whose records are read. Get account's call history and Get account's call logs list `phone:read:list_call_logs:admin` or `phone:read:list_call_logs:master`. Get user's call history, Get user's call logs, Sync user's call history and Sync user's call logs list those same two scopes and add the unsuffixed `phone:read:list_call_logs`.

This split follows a wider pattern across the three tables. An unsuffixed scope, meaning one that ends in neither `:admin` nor `:master`, shows up in the Call Logs table on endpoints that act on a user's call logs, call history or AI call summary. In the Call Queues and Carrier Reseller tables, every scope ends in `:admin` or `:master`.